**Three comparisons from Austin Lau's use of Claude Cowork**

Austin Lau, growth marketing lead at Anthropic, wrote about his habits with Claude Cowork on June 3, 2026. Claude Cowork is the workspace in the Claude desktop app where users delegate multi-step tasks. The figures below are his own reports and estimates.

| Comparison | One side | Other side |
|---|---|---|
| Weekly reporting | About 30 minutes a week before | Five minutes a week with scheduling in Claude Cowork |
| Closing gaps in a request | 30 seconds to answer five questions up front | Time, tokens and a painful fix when found afterwards |
| Kind of output | Chat: a thought in your head | Claude Cowork: something you'll hand to someone else |

**Reporting.** Lau's report runs automatically each week. He uses the five minutes left for work needing his judgement: adding missing context and workshopping the callouts.

**Questions first.** The single most useful habit Lau has built is making Claude ask questions before starting. His suggested prompt line reads: "Before we begin, repeat my ask back to me so we're aligned, then ask me as many clarifying questions as you have." He says this brings out unstated details, such as which time period applies, what "good" means, or which edge cases only the user knows. The trap it avoids is assuming Claude shares what seems obvious to the user.

**Chat and Claude Cowork.** Lau said that chat is not the "old" thing. It remains where he talks through positioning problems, pressure-tests ideas before he commits, and asks random questions.